**Picking up from just before a declined request**

After Claude declines a turn on a message thread (beta), the old thread shouldn't be continued, since the API might already hold that turn. The safe route is a new thread that begins from the earlier conversation, and the SDK thread helper takes it unprompted. You still see the response with `stop_reason: "refusal"`, but the messages you passed to that call are withdrawn, so the next thing to send is a reworded version. Quitting a stream once it displays the refusal counts as a refusal too.